**Stopping an upload instead of reporting it**

A game studio marks unreleased design documents as Confidential and wants them kept out of claude.ai chats. A developer's workaround polls for new uploads, checks each file's marking, and messages the person who uploaded it. The file is already in the chat by the time the message goes out.

The workaround relies on the Compliance API, which shows the Microsoft Purview sensitivity labels (MIP labels) that a file had at upload. That reporting is in beta for Claude Enterprise organizations and appears in the `purview_sensitivity_labels` field of file metadata, chat messages, and Activity Feed upload activities. It describes uploads that have happened, which suits review and reporting.

Allowing or denying an upload by its label is done elsewhere, with label checks in Inference hooks. The studio should use label checks in Inference hooks for the allow-or-deny decision, and keep its Compliance API reader for seeing which labels uploaded files carried.